Before recommending an add-on to his client, a freelance consultant for an online tea shop wants to see what it can actually do. He asks whether it stops at planning or also has pieces for changing words, swapping pictures and saving the result.

The Claude marketplace listing for the Intuit Mailchimp plugin, which creates marketing campaigns, names 12 tools:

- `campaign-planner`
- `edit-campaign`
- `save-to-mailchimp`
- `get-email-themes`
- `replace-image`
- `edit-text`
- `apply-theme`
- `set-active-campaign`
- `get-enrichment`
- `get-campaign-content`
- `generate-image`
- `scrape-product-images`

He can check his questions against those names. Three of them mention images (`replace-image`, `generate-image`, `scrape-product-images`), two mention themes (`get-email-themes`, `apply-theme`), two begin with "edit" (`edit-campaign`, `edit-text`), and `save-to-mailchimp` names Mailchimp as the place to save.